**`CLAUDE_CODE_DISABLE_REFUSAL_FALLBACK=1`**

`CLAUDE_CODE_DISABLE_REFUSAL_FALLBACK` turns off the automatic model switches that Claude Code makes after a flagged message. The value to set is `1`:

```
CLAUDE_CODE_DISABLE_REFUSAL_FALLBACK=1
```

Claude Code 2.1.312, released October 27, 2026, widened the reach of these switches so that they also covered model names Claude Code doesn't recognize, custom deployment names being one example.